Arms and doses, endpoints, responder counts per arm (n/N), adverse event rates and discrepancies are examples of tabular data that earn a short table in a trial's analysis document in the Clinical Trial Forecast skill. Otherwise the findings are told as tight narrative, organized with one section for each worker group in a prescribed order and including numbers and citations; confidence is stated when it is not high. This layout for the body of `analysis_markdown` is laid down in the `trial_checklist_condense` prompt.